**Q: I gave a Claude workspace a custom rate limit a while back and now I want it gone. I'm assuming the API has a separate endpoint just for removing overrides?**

Removing an override goes through the same endpoint that sets one. Set Workspace Rate Limits, in the Claude API's beta organization endpoints, either sets or clears rate-limit overrides:

```
POST /v1/organizations/workspaces/{workspace_id}/rate_limits/{rate_limit_id}
```

Each call acts on one rate-limit group in one workspace, and the path carries two identifiers, `{workspace_id}` and `{rate_limit_id}`. To check the workspace's limits before or after the change, use List Workspace Rate Limits, which is `GET /v1/organizations/workspaces/{workspace_id}/rate_limits`.